Searching the Terraform Registry for a way to declare "one agent run," a developer on a translation-agency portal finds nothing. The portal's agent and environment for Managed Agents are already defined with the Anthropic Terraform provider (`anthropics/anthropic`), and each uploaded document should start a new session.

Sessions aren't resources in this provider, so there is no block to write. The work is split in two. Terraform outputs the values that a session uses, at minimum the agent's `id` and the `environment_id`. The portal's backend then passes those values to the Claude Platform SDK's method for creating a session whenever an upload arrives.

If the agency wanted sessions at fixed times rather than on upload, a scheduled deployment would be the right choice instead.